The toolbar in Hana's web-based design app is packed with tiny icons. In a full screenshot of the page they are hard to tell apart, and she wonders whether the browser automation she is building with Claude can get a closer look at one corner.

The Claude beta Messages API covers this with `zoom`, a tool in the browser toolset. It returns a cropped screenshot of a given region of the viewport (the browser's visible area), scaled up for closer inspection. Small icons, buttons and text are the cases it is useful for. Its input type is `BetaBrowserZoomInput`, which takes a `region` of four numbers in viewport pixels and an optional `tab_id`.

An input that covers Hana's toolbar could look like this:

```json
{ "region": [0, 0, 320, 60] }
```

Because `tab_id` is left out, the crop comes from the active tab.